The build container for a ski resort's snow-report generator is a stripped-down image with an aging Rust toolchain, and the program itself is entirely blocking code. Before adding Claude, the developer wants to know what has to change.

The Anthropic Rust SDK, the beta `anthropic` crate for the Claude API, needs Rust 1.94.1 or later, and it needs a C compiler, so the image must have both. The SDK is also async only: there is no blocking client, which is why tokio is installed next to it.

```bash
cargo add anthropic
cargo add tokio --features macros,rt-multi-thread
```

Those two commands cover ordinary message requests, made from a `#[tokio::main]` async function. A program that calls the Admin API takes one more step, because that part sits behind the `admin` feature:

```bash
cargo add anthropic --features admin
```